**Q: Is `workspace_id` on an Anthropic federation rule just a label? I was going to paste in whichever workspace came first.**

Choose it deliberately. In Workload Identity Federation, the rule's `workspace_id` (a `wrkspc_...` ID) names the workspace whose quota, billing and rate limits apply to tokens minted under that rule. It must belong to the same organization, and the rule's target service account must be a member of it.

The field is required when you create the rule, with one alternative: set the boolean `applies_to_all_workspaces` to `true`, which enables the rule in every workspace of the organization. With a rule enabled for all workspaces, the token exchange request to `POST /v1/oauth/token` must include its own `workspace_id`.